Claude Code is Anthropic's command-line interface for software engineering teams. It runs in the terminal and in an IDE (integrated development environment), and Anthropic's Claude Science product guide lists it as best for agentic software engineering inside a repository. In life sciences organizations it supports scientific computing, biostatistics programming and platform groups, which build and maintain production pipelines and internal tools under version control.